A beekeeping advisor on Claude Sonnet 5.5 keeps season-long conversations, and its developer is designing one database row per Claude API call so she can later tell when earlier reasoning was discarded. The feature involved is preserved thinking, which drops or rejects a `thinking` block once the history before it changes. Production telemetry should store what `drop_block_probe.py` records:

- conversation id and turn index
- how many thinking blocks the request replayed
- every `input_transformations` entry, the response's report on affected blocks
- the `anthropic-thinking-prefix-mismatch` header, if present
- HTTP status, plus the error text on a 400
- request id
- a client-side digest: hashes of the canonical `system`, the name-keyed `tools`, and `messages` up to each replayed thinking block

Anthropic has not published that header, and it may change or stop, so the digest lets her find the altered request without it.